`gh_path_shim=true` is a value in the `[runner:session] governed git ACTIVE` line that a Claude Code self-hosted runner logs for a session. It shows that Anthropic-managed git serves that session's `gh`, meaning the built-in `gh` that Claude Code v2.1.287 or later can provide when the image has no GitHub CLI. Anthropic makes this decision for each session separately, and a session it doesn't serve this way has no `gh`. Self-hosted environments are in public beta on Team and Enterprise plans.